The `slack` block of `anthropic_beta_claude_tag_slack_channel`, a data source in the public beta Anthropic Terraform provider, is a read-only set of Slack's own identifiers for a channel set up for Claude Tag. It has two string attributes. `channel_id` is Slack's identifier for the channel and starts with `C` or `G`, such as `C0456EFGH`. `workspace_id` is Slack's identifier for the workspace the channel is in and starts with `T`, such as `T0123ABCD`.

```hcl
data "anthropic_beta_claude_tag_slack_channel" "example" {
  id = "slch_..."
}

output "slack_channel_id" {
  value = data.anthropic_beta_claude_tag_slack_channel.example.slack.channel_id
}
```